# Worked example: one weather agent, two sessions, in Claude Managed Agents (Python)

A Claude Agent SDK program defined `get_weather` with `@tool` (`tool()` in TypeScript). In Claude Managed Agents (beta, `managed-agents-2026-04-01`), the tool is described on the agent by a `custom` entry with a name, a description and a JSON Schema. Setup runs a single time:

```python
from anthropic import Anthropic

client = Anthropic()

agent = client.beta.agents.create(
    name="weather-agent",
    model="claude-opus-5-6",
    system="You are a concise weather assistant.",
    tools=[
        {
            "type": "custom",
            "name": "get_weather",
            "description": "Get the current weather for a city.",
            "input_schema": {
                "type": "object",
                "properties": {"city": {"type": "string"}},
                "required": ["city"],
            },
        }
    ],
)
environment = client.beta.environments.create(
    name="weather-env",
    config={
        "type": "cloud",
        "networking": {"type": "limited", "allow_package_managers": True},
    },
)
```

Two separate conversations share those resources:

```python
pinned = {"type": "agent", "id": agent.id, "version": agent.version}
first = client.beta.sessions.create(agent=pinned, environment_id=environment.id)
second = client.beta.sessions.create(agent=pinned, environment_id=environment.id)
```

Both sessions are tied to one agent version. Updates that change the agent create further server-side versions, and choosing which version sessions pin is how you promote or roll back with no deploy.

Each session is then driven the same way. Open `with client.beta.sessions.events.stream(first.id) as stream:`, and within that block send a `user.message` through `client.beta.sessions.events.send(...)`. As events arrive, collect the text blocks in `event.content` for `agent.message`, and answer `agent.custom_tool_use` with a `user.custom_tool_result`. A `session.status_idle` event ends the loop only when `event.stop_reason` is set and `event.stop_reason.type == "end_turn"`.